**Comparison: send-invoice, set-recurring-invoices and void-invoice**

Three skills in MakeBox's Invoices & Payments for GoHighLevel plugin for Claude create or cancel invoices. A skill here is a named task with a description of when to use it. The table follows those descriptions.

| | send-invoice | set-recurring-invoices | void-invoice |
|---|---|---|---|
| Purpose | Prepares and sends one invoice | Sets up, lists and stops recurring invoices | Voids an invoice that is wrong, double or no longer needed |
| Check before acting | The user checks customer, lines, total and due date, then approves | Each action follows approval | Shows exactly which invoice and what follows from voiding it |
| Trigger words include | invoice, bill, charge | recurring, repeating | void, cancel, delete, remove, take back |

The first two differ in how often a bill goes out. With send-invoice, a plain request becomes a single invoice, and once the user approves it, it is sent from GoHighLevel by email or SMS. With set-recurring-invoices, the result is an invoice that GoHighLevel sends by itself every week, month or year.

Ending things is also divided between two skills. Stopping a recurring invoice is part of set-recurring-invoices, which can list the recurring invoices that exist as well. An invoice that was issued in error, issued twice or is no longer needed falls to void-invoice, which identifies the exact GoHighLevel invoice and lays out the consequences before voiding it.